**Batch processing support for `advisor_20260301`**

Batch processing on Claude Platform accepts requests that carry the beta advisor tool, `advisor_20260301`, which lets an executor model consult a stronger advisor model during generation. Each batch item reports its own `usage.iterations` array. In that array, entries with `type: "advisor_message"` are billed at the advisor model's rates and entries with `type: "message"` at the executor model's rates. The top-level `usage` fields count executor tokens only.